**`advisor_result` and the executors that can use Claude Opus 4.8**

`advisor_result`, with its `text` field, is the form in which the Claude API's beta advisor tool delivers readable advice. Only an advisor that returns plaintext, such as Claude Opus 4.8, produces it. The choice is limited by the executor, the request's top-level `model`. Both `claude-opus-4-8` and `claude-opus-4-7` are valid advisors for just seven executors: `claude-haiku-4-5`, `claude-sonnet-4-6`, `claude-sonnet-5`, `claude-haiku-5-5`, `claude-opus-4-6`, `claude-opus-4-7` and `claude-opus-4-8`.

```json
{
  "type": "advisor_20260301",
  "name": "advisor",
  "model": "claude-opus-4-8"
}
```